**Q: New here. What effort does Claude Sonnet 5 run at out of the box, and is there anything stronger?**

Effort is the control for how many tokens Claude spends on a response: higher levels spend more for more capability. Claude Sonnet 5 defaults to `high` on both the Claude API and Claude Code. That default suits complex reasoning, coding and agentic tasks where quality matters more than speed or cost.

Two levels sit above it. Choose `xhigh` for the hardest coding and agentic tasks. Choose `max` when a task needs the absolute highest capability and you place no constraints on token spending. In the Messages API you pick a level with `output_config.effort`. For example, the Python SDK's `client.messages.create` takes `output_config={"effort": "xhigh"}` alongside `model="claude-sonnet-5"`.